An internal dashboard for a logistics company starts a Claude Managed Agents session whenever a dispatcher clicks "Ask the assistant". The developer wants a minimal TypeScript routine that greets the agent and shows every event from the very first one.

Three steps do it, and their order matters. The code opens the session's event stream, sends the `user.message` event that kicks off the work, and then iterates over the stream:

```ts
const stream = await client.beta.sessions.events.stream(session.id)
await client.beta.sessions.events.send(session.id, {
  events: [{ type: 'user.message', content: [{ type: 'text', text: 'Hello' }] }],
})
for await (const event of stream) { /* ... */ }
```

Both calls live under the SDK's `client.beta.sessions.events` namespace and take the session's ID. Awaiting `stream()` ahead of `send()` matters because an agent that receives the message earlier may emit its first events before the dashboard is attached, and the dashboard would miss them.